With its default of no value, `risk_detection.retention_age` deletes nothing. Self-hosted Claude Managed Agents then keeps the reviews from risk detection, the feature that flags risky sessions, in your database without expiry, and a review outlasts the session it covers if that session is deleted. Giving the setting a value makes the server delete reviews and past checks once they pass that age. Treat the edit as permanent: deletion begins about a minute after you apply the change, can't be undone, and keeps going even if you turn risk detection off.